# XML Tags as Structure in Prompts for Claude

A prompt for Claude often carries more than a request. It may also hold material that the application has interpolated, meaning inserted into a prompt template from a variable. As the amount of content grows, Claude can sometimes struggle to tell which pieces of text belong together or what each section is meant to represent. XML tags are a simple remedy, and they are especially helpful when large amounts of data are interpolated.

## The boundary problem

Suppose a prompt asks Claude to analyze 20 pages of sales records. The request comes first, the records follow, and a list of analysis steps closes the prompt. If nothing marks where the records begin and end, Claude might have trouble distinguishing the instructions from the data it is supposed to analyze.

## Tags as containers

An XML tag pair consists of an opening tag, such as `<sales_records>`, and a matching closing tag, `</sales_records>`. Whatever sits between them forms one distinct portion of the prompt. The pair works as a clear delimiter, and those delimiters help Claude understand how the prompt is organized.

```
Write a one page decision report on the 30% drop in sales.

<sales_records>
{sales_records}
</sales_records>

Follow these analysis steps:
{analysis_steps}
```

In this template, the records are enclosed in their own container, and the instructions stand outside it.

## Choosing names

The prompt author invents the tag names. A custom name that describes its contents does two jobs at once: it marks a boundary, and it gives Claude context about the type of data inside. The name `<sales_records>` makes it immediately clear that the enclosed text is sales data.